Scope determines where a personal or service account Developer API key works on the Claude API. With a scope of one workspace, the key works only there, and it also stops working if its owner loses access to that workspace or the workspace is archived. With a scope of the organization, the key works in several workspaces, so every Claude API request has to name one in the `anthropic-workspace-id` header.